When everything is already initialized, the `start` skill of Anthropic's productivity plugin has Claude orient the user toward two follow-up commands with this message:

```
Dashboard open. Your tasks and memory are both loaded.
- /productivity:update to sync tasks and check memory
- /productivity:update --comprehensive for a deep scan of all activity
```

The plain form handles task syncing and a memory check, while the `--comprehensive` flag extends it to a deep scan.